**Q: I'm the Primary Owner of our Claude Team plan and I'm a bit nervous about clicking the annual button. I don't want to commit us to a year without knowing the amount. Do I get to see the price first?**

Yes, you see it before you confirm. When an Owner or Primary Owner moves a Claude Team plan from monthly to annual billing, a confirmation screen displays the total cost of the upgrade. That screen comes after you click "Switch to Annual" in the Billing settings or "Switch to Annual plan" on the /upgrade page. Read the total there, and click "Confirm subscription" once you're ready to go ahead with the annual plan.